**Q: All my Java code does is tag a vault credential with `metadata` and fix its `displayName`. No secrets change. Does that count as a restricted call?**

It counts when the code runs in a `limited` cloud sandbox of Claude Managed Agents (beta). A change to only `metadata` or the display name (`display_name`; `displayName` in Java and PHP; `DisplayName` in C# and Go) gets 403. So does creating or updating a vault, creating a `static_bearer` or `environment_variable` credential, or updating such a credential's `auth` (`Auth` in C# and Go).

Timing follows key ownership. For another organization's key, the 403 arrives in stages from December 14, 2026. For the session's organization's key, it starts at a later date. Relocate the call even while it still works.